`mail.host` carries an extra instruction for Docker Compose deployments of self-hosted Claude Managed Agents: use the SMTP server's full hostname. For a server named `smtp.example.com`, that means writing the whole name and not a shortened `smtp`. The general rules for the setting still hold on Docker Compose, so the value has no port and must match the SMTP server's certificate. It goes in the settings file, under `mail`.